**Inline visualizations (Claude for Government setting)**

**Inline visualizations** lets Claude draw interactive charts, diagrams, and question forms in its replies without asking first. This Claude for Government setting is off by default and applies to Claude Desktop 19.9903.0 or later. The drawings run on the member's computer, can include links, and have no network access by default. At most they can reach cdnjs, jsDelivr, unpkg, esm.sh, and Google Fonts, each only if **Allowed network hosts**, the list of hostnames that tools may reach, allows it.